To learn that a cloud recording has begun in a Zoom Video SDK for Linux session, listen in your delegate, the class that receives SDK callbacks, and compare the reported `RecordingStatus` with `Recording_Start`. A match means the recording is under way. The status arrives together with an `IZoomVideoSDKRecordingConsentHandler*` named `handler`, and the callback carrying both is `onCloudRecordingStatus`.

```cpp
// Listen in delegate
void onCloudRecordingStatus(RecordingStatus status, 
                            IZoomVideoSDKRecordingConsentHandler* handler) override {
    if (status == Recording_Start) {
        printf("Recording started\n");
    }
}
```